**Review comments on a draft Claude Enterprise rollout plan**

The plan below was written for an organization on a usage-based Claude Enterprise plan. Each draft line is followed by the reviewer's comment.

> "Launch to everyone first and finish the configuration afterward."

The order is backward. Technical Setup is the first of four deployment phases, followed by Change Management & Launch, Enablement & Training, and Scaling Adoption. The technical steps should be complete before Claude is launched to the organization.

> "Our domain is verified, so employees' personal accounts have already joined us."

Verification doesn't move accounts. Domain claiming, a separate and optional step, is what moves personal accounts on the verified domain into the organization.

> "We can try claiming for a week and undo it if people object."

Claiming cannot be reversed. It also has three prerequisites that the plan omits: restricted organization creation, enforced single sign-on (SSO), and provisioning by SCIM (automatic sync from the identity provider) or JIT (account creation at first SSO login).

> "If we skip claiming, restricted organization creation is pointless."

Turn that setting on either way. Without a claim, existing personal accounts on the domain stay outside the organization, but the setting still stops new ones.

> "Spending will stop at a default cap."

On usage-based plans, spend isn't capped when no limits are set. Add a step to set spend limits for the organization, for groups or for individual members.

> "Our data will train Claude models unless we opt out."

Correct this line. By default, a Claude Enterprise organization's data is not used to train Claude models.